**`user_usage_report` and `user_cost_report`: the equivalent query**

`user_usage_report` and `user_cost_report` are legacy Claude Enterprise endpoints that return one row per user. The beta Usage and Cost Analytics API reproduces them on `/analytics/usage` or `/analytics/cost` with a grouping and a filter:

```
group_by[]=actor&actor_types[]=user_actor
```

An actor is the identity that made a request. Both halves matter. With the grouping but without the `actor_types[]` filter, the results also contain rows for non-user identities and a row with `actor: null`, which holds unattributed usage.